**How names and contact details can end up in training data**

A name, a piece of contact information, or a work or biographical detail can be present in the content Anthropic gathers to train models such as Claude. Its presence does not mean that Anthropic went looking for that person, because finding information about specific individuals is not the aim when the material is assembled. Anthropic describes such personal data as contained in its training material incidentally.